A first-time founder gets no natural signal that an application has a security flaw, because vulnerabilities stay hidden until someone exploits them, whereas a broken feature is plain to see. Working code from an agentic coding tool is therefore not necessarily secure code. Anthropic's Founder's Playbook makes this point under the heading "Insecure by inexperience," one of the challenges it lists for AI-native startups at the minimum viable product (MVP) stage.